Oskar, a site reliability engineer at a ticketing company, wants to see the network exactly as his Claude Code runner pods see it, in a pod that only waits for his commands.

Setup for Claude Code's self-hosted Agent Proxy (public beta) uses a stand-in pod for this. To test the runner egress rule, which limits what runners can reach, Oskar starts a pod named `egress-check` from the runner's pod template with `command: ["sleep", "3600"]`. He leaves out the template's arguments, probes, secret and init container. If he opened direct API access, the pod also gets the `direct-api` label.

Once it is running, he sets `NODE` in the egress check script, `egress-check.sh`, to its node's addresses and an open port. From a shell with cluster access, he runs:

```bash
kubectl -n claude-runners exec -i egress-check -- bash -s < egress-check.sh
```